**Top-level effort and the prompt cache**

Top-level effort, the request-wide `output_config.effort` value on the Claude API, interacts with prompt caching: changing it partway through a session invalidates the cache. In a cost comparison between effort levels, that invalidation distorts the numbers. An effort sweep, which measures the same samples at several levels, should therefore give each level its own separate session, with the value held fixed from the first request to the last.